**Relabeling a Claude Code plugin safely**

A maintainer who wants different wording to appear in the `/plugin` interface should not edit the plugin's identifier to get it. Existing installs depend on that identifier: it appears in `/plugin install` commands such as `/plugin install code-formatter@your-marketplace` and in users' `enabledPlugins` and `pluginConfigs` settings, so altering `name` breaks all of them. The field meant for the visible label is `displayName`, which goes in `plugin.json` while `name` stays as it was.